**Crash log records in Claude for M365**

A crash log record travels with the Claude for M365 add-in's other logs, either to Anthropic or to the organization's custom OpenTelemetry collector. It includes the error type, any HTTP status, where in the add-in's code the error happened, the add-in's version, and a session ID. The error text is not included. With a Claude account sign-in, the add-in sends the record only when the organization's settings have loaded and allow third-party analytics. In third-party platform deployments, it is sent unless the add-in is managed from the Enterprise Admin Console.